**The chain of accountability in Access Transparency**

When Anthropic personnel look at a customer's prompts or responses, Access Transparency makes the look visible to that customer. The feature is built as a chain with four links.

The first link is a limit on access itself. Anthropic staff reach customer content only under defined conditions. The purpose must be safety review or incident response, and the access must fall under a reason code, one of a published set of justifications.

Instrumentation forms the second link. Anthropic's internal tooling that can reach covered content emits an event on each view. Covered content means the prompts and responses that fall within the feature's scope. The events stand for people. Anthropic's automated safety systems run in a secured pipeline with no interactive human access, and their processing generates no human-access event.

Delivery comes third. Once Access Transparency is enabled for an organization, every view of its retained covered content by an Anthropic employee writes an activity named `anthropic_access` to the organization's Compliance API Activity Feed. That name is what an organization searches for when it wants to find staff views.

The last link is tamper evidence. The transparency log, which is in beta, is an append-only, signed record that the organization can verify independently of Anthropic's serving systems. Its reach begins at its creation: each event recorded after the organization's log is created is also committed to the log, and events recorded before that point are not committed to it.